**A colleague told me the Zoom Whiteboard MCP server only advertises read permissions and nothing for writing. Is that accurate?**

It isn't. The Whiteboard MCP reference in the Zoom plugin, a partner-built Claude plugin in anthropics/knowledge-work-plugins, reports that the protected-resource metadata for Whiteboard MCP advertised three supported scopes, and one of them is a write scope:

```text
whiteboard:write:whiteboard
whiteboard:read:list_whiteboards
whiteboard:read:whiteboard
```

The two read scopes are the same ones that the plugin's reference includes in the required user OAuth set for `list_whiteboards` and `get_a_whiteboard`. The reference records this list in the past tense, as what the metadata advertised.